**When exactly does an async call stop being "running"?**

*I'm building the bookkeeping for my own tool loop on the Messages API. My background job has exited. Is the async call over at that moment?*

Not yet. An async call is a tool call whose first result, the one in the `user` message right after the call, has `status: "running"`. It counts as running until its final result is in `messages`. A final result is any `tool_result` block for the call that isn't marked `status: "running"`.

So the job exiting on your side changes nothing by itself. The API reads a call's state only from the conversation and doesn't report which calls are running, which makes tracking them your application's task. Add the final result to `messages` to end the call. Async tools require Claude Opus 4.8 or a newer model.